A model-grouped profile shows Claude API spend per model, and it cannot separate traffic that can wait from traffic that cannot. Sizing batch savings therefore starts with segmenting the usage data. Grouping by `service_tier` shows which traffic already batches. A finer `time_bucket_width` exposes scheduled spikes. The third input comes from a person: the application's owner is asked which traffic tolerates delay. The 50% batch ceiling is applied only after those three checks.